Two output formats are possible when `spire-agent api fetch jwt` fetches a JWT-SVID, the signed SPIFFE token used for Claude API federation, and each needs its own filter. A SPIRE version without an `-output` flag prints a labeled block, which is piped through `awk`:

```bash
awk '/^[[:space:]]*eyJ/{print $1; exit}'
```

A version that has the flag can return the SVID response and the bundle response together as a two-element JSON array. That format is requested with `-output json`, and `jq` isolates the token:

```bash
jq -r '.[0].svids[0].svid'
```